A multi-turn agent's prompt on the Claude API has two parts to cache: a system prefix that stays static and a conversation tail that grows with each turn. Each part gets its own prompt caching mechanism. The static prefix receives a single explicit cache breakpoint. The tail is left to top-level automatic caching, in environments where that option is available.